One marker per turn is the most to use when caching batched computer use or browser use activity in the Claude API. A second marker in the same batch buys nothing, because every marker there takes effect at the batch's end and they merge into one breakpoint. It does have a cost, as a request allows four breakpoints and each marker is counted. Choose a single member `tool_use` or `tool_result` block of the batch action and set `cache_control` on it.